`daily-visitor-brief` (Daily Visitor Brief) is a skill in the Leadfeeder plugin for Claude that builds a prioritised daily brief of the companies visiting a user's website, using Leadfeeder data. It ranks them by ICP fit, meaning how well a company matches the ideal customer profile, and by engagement signal. The skill is meant for requests such as "what should I work on today".